**Q: Checking my notes on Phase 3 of the bio-research plugin's Optimization Function Selection skill: my goal picks the framework, and I need at least medium-high on one axis. Correct?**

Correct. In this skill from Anthropic's knowledge-work-plugins repository, goal A (fundamental knowledge) maps to the Basic Science framework, B (enabling experiments) to Technology Development, and C (solving a practical problem) to Invention. Four steps follow:

1. State the framework: "This project should be evaluated as [basic science/technology development/invention]."
2. Define the specific metric that the X-axis and the Y-axis each measure.
3. Score each axis Low, Medium or High, with reasoning.
4. Run the threshold check. The project should score at least medium-high on one axis, and low-medium on both signals a problem.